A front-end developer wants chat answers about seats and sales to be backed by structured views, and she is looking for the code that produces them in a ticketing setting. The entertainment example in the anthropics/commerce-agents repository adds three presentation functions, each in its own file. `present_venue_map`, in `api/venue_map.py`, gives the room's tiers with live prices and counts. `present_hold`, in `api/hold_view.py`, gives the held lines and the countdown on the hold. `present_event_pacing`, in `api/event_pacing.py`, gives sell-through per tier against the comparable baseline, along with hold buckets and waitlist depth. To trace how a buyer sees the time left on reserved tickets, she opens `api/hold_view.py`; for how a show is selling tier by tier, she opens `api/event_pacing.py`.